Reading sign-ins, or parent-level events such as a change to Require SSO, takes an API key that works across every organization under a Claude parent organization. A key limited to one child organization can't see those events. In centralized management (beta, Enterprise plans), child admins may keep creating keys for their own organization, but making a cross-organization key or re-enabling a disabled one is beyond their permissions. Parent owners and admins handle those keys on the API keys page at admin.claude.com.